The categorization prompt is the first request in a routing workflow, a Claude API pattern that classifies input before choosing how to process it. The server sends it to Claude as a user message. It can wrap the input and the available options in XML tags, as in this example for a video script generator:

```
Categorize the topic of a video into one of the listed categories:
<topic>Python functions</topic>

<categories>
- Educational
- Entertainment
- Comedy
- Personal vlog
- Reviews
- Storytelling
</categories>
```